**Q: I assumed advisor consultations in Claude Code were free, or at least charged at my main model's price. How are they billed?**

Neither assumption holds. The advisor, a deprecated feature in which Claude consults a second model, reads the conversation on every call. Each call therefore consumes tokens at the advisor model's rates, on top of your main model's usage. Billing depends on your account type:

- **API billing**: you pay the advisor model's input and output rates for advisor tokens.
- **Subscription plans**: advisor usage counts toward your plan's usage limits.

Subscriptions have one exception. On plans where Fable usage bills to usage credits, a Fable advisor bills to usage credits as well. Pricing for the advisor may change.